**I opened my status line cache file out of curiosity and all it contains is `||`. Is it corrupted? I copied Claude Code's caching example.**

The file is fine. The Claude Code status line caching example saves git state as a single pipe-delimited line in the form `branch|staged|modified`. When the directory isn't a git repository, it writes `||`, which is the same three fields left empty. The Python and Node.js versions also write `||` if a git command fails.

Bash reads the line back into three variables:

```bash
IFS='|' read -r BRANCH STAGED MODIFIED < "$CACHE_FILE"
```

Python and Node.js split the text on `|` instead, as in this Python code:

```python
with open(CACHE_FILE) as f:
    branch, staged, modified = f.read().strip().split('|')
```

With an empty branch, the status line leaves out the git portion.